**At what point in a request do tool result clearing and thinking clearing kick in? Does my code do the trimming before sending?**

Your code does no trimming. These two context editing strategies, `clear_tool_uses_20250919` for tool results and `clear_thinking_20251015` for thinking blocks, are server-side: they run in the Claude API and are applied before the prompt reaches Claude. What they do is clear specific content from the conversation history, and your application keeps its full, unmodified copy without needing to sync it with the edited version.

Each strategy can be configured independently, so the settings you choose for tool results are separate from those for thinking. Context editing is in beta and requires the header `context-management-2025-06-27`.